**Reference: the deliverables of a call-list run**

The `call-list` skill, part of Anthropic's Small Business plugin, presents its chat output in a fixed order: the ranked call list with talk tracks, proposed calendar blocks for confirmation, and then follow-up drafts with a question about which to send.

**Call cards.** A card opens with the rank, contact name and company. The next line gives the deal's currency code and amount, its stage and the days since last contact. The most recent activity appears as the signal. Three talking points follow, two from email or deal context plus an open question to ask. A one-sentence goal finishes the card: advance to the next stage, re-engage or close.

**Follow-up drafts.** These are written for leads with an unanswered email older than 3 days:

```
Subject: Re: {thread subject}

Hi {first name},

{One sentence referencing prior conversation}. {One sentence with a clear next step or question}.

{Sign-off}
```

**CALL SHEET.** This artifact accompanies the chat summary and never replaces it. It uses the house style in `../../shared/artifact-style.md` and is meant to be printed and used while dialing. Each lead has one row with the call goal, two or three short talking points and a blank outcome line. As a work sheet and not a dashboard, it carries no stat tiles or charts.

**Closing offer.** One line says what got built, followed by the most relevant next step, usually "write this outreach" (`outreach-composer`) for leads needing email instead of a call. "Fill my funnel" (`/grow-pipeline`) or "update the CRM" (`crm-autopilot`) may be added. Three offers is the maximum, and any declined earlier in the session are skipped.